`allowed_callers: ["direct"]` is mandatory when `web_search_20260209` or a later version of Claude's web search tool is paired with a model that does not support programmatic tool calling. Those versions call search from code execution by default, for dynamic filtering. If the setting is missing for such a model, the Claude API rejects the request with a 400 error whose message says to set it. A working entry looks like this:

```json
{
  "type": "web_search_20260318",
  "name": "web_search",
  "allowed_callers": ["direct"]
}
```